Who should own an AI agent that applies brand voice or planning conventions? The team that owns that standard should own or administer it, and internal subject matter experts can help build the agents a team relies on. Since feedback can improve an agent with time, its memory can grow as work proceeds, with the agent asked to keep worthwhile decisions and to delete those that are no longer relevant or true. Anthropic offered this guidance in its September 29, 2026 article on Asana's human-agent teams.